**`QUIET_LIMIT = 5` and `MAX_REMINDERS = 3` in action**

`QUIET_LIMIT = 5` makes Anthropic's Python quiet-agent example (beta) wait for five silent steps before reminding Claude, and `MAX_REMINDERS = 3` allows three reminders at most while the silence lasts. Sending one zeroes `quiet_steps` and raises `reminders` by one. A step in which Claude shows the user something (`spoke` is true) zeroes both counters. `REMINDER` is the request for an update.

```python
if spoke:
    quiet_steps = reminders = 0
else:
    quiet_steps += 1
if quiet_steps >= QUIET_LIMIT and reminders < MAX_REMINDERS:
    messages.append(
        {"role": "system", "content": REMINDER, "clear_at": "next_user_message"}
    )
    quiet_steps = 0
    reminders += 1
```